A bicycle retailer's support agent writes notes to memory files while it works. Every deploy kills the handler process abruptly, and the developer wants jobs in progress to save those notes and clean up first.

A Python webhook handler for self-hosted workers in Claude Managed Agents (beta) does this by cancelling tasks in an orderly way. It records each running task in a set, and a routine awaited from the host's shutdown hook cancels them all and waits. Cancellation lets an in-flight work item upload changed memory files and remove its memory store directories before the process exits.

```python
inflight: set[asyncio.Task[None]] = set()

async def shutdown() -> None:
    for task in inflight:
        task.cancel()
    await asyncio.gather(*inflight, return_exceptions=True)
```

When the handler creates a task, it calls `inflight.add(task)` and `task.add_done_callback(inflight.discard)`, so finished tasks leave the set.